To mark a state as finished, the Medicaid policy crawl in the fraud-detection skill of Anthropic's healthcare plugin records the index URL it found, the number of PDFs and a single-line note, and changes the state's checkbox from `[ ]` to `[x]`. This happens once the state's `<state>.json` config has been written. All of these edits go into the crawl's checklist file, `STATES.md`.